Removed access, access that never existed, or a setup that is no longer accepted can each make a linked cloud account fail its refresh in the Verification Portal for Claude Platform. The repair retraces the linking steps. From **Linked accounts**, click **Link account**, enter that same account, run the displayed setup, and click **I’ve granted access** followed by **Verify**. Google Cloud projects are entered by project ID rather than by the listed number. Follow this sequence when a refresh says “Couldn’t verify access”.